Ask Claude is an internal channel at Cyera where employee questions about Claude arrive. A scheduled task checks it about every 30 minutes, reads new messages against Cyera's knowledge bases and past answers, and drafts replies for the owner's review. Anthropic's case study reports that this cut daily triage from five or six hours to roughly 30 minutes. The setup follows the shape that Cyera's Claude workflows share: an agent takes the repetitive first pass, and a person reviews before anything ships.